Under the `procedure-coding` skill in Anthropic's anthropics/healthcare repository, ancillary services that ride alongside a visit are billed on their own. A blood draw for any lab is a separately billable venipuncture. Each lab test that was ordered and has a result in the note bills its own code, and an ECG or pulse-ox performed in the visit also gets its own code. For an injection, infusion or IV push administered during the visit, Claude codes the administration plus an add-on for each additional sequential push or hour.